**Is `"version": 1` valid in an Anthropic profile, or does it need quotes?**

*Generating these files from a template and want the type right.*

Use a quoted string in `major.minor` format, placed at the top level:

```json
{ "version": "1.0" }
```

A profile is the named configuration that the Claude SDK and the `ant` CLI read, and both of its files carry this field: the config file at `<config_dir>/configs/<profile>.json` and the credentials file at `<config_dir>/credentials/<profile>.json`. The SDK writes the field automatically.

Your template can also leave it out. When a config authored by hand omits `version`, the SDK treats the file as the current version.